`API_TIMEOUT_MS` and `CLAUDE_STREAM_FIRST_BYTE_TIMEOUT_MS` are the two variables to raise for `API Error: No response from API` in Claude Code. Raise `API_TIMEOUT_MS` when a proxy or gateway on your network holds responses until they complete, which lengthens the retry's wait. On Amazon Bedrock, raise `CLAUDE_STREAM_FIRST_BYTE_TIMEOUT_MS` as well. Also raise `CLAUDE_STREAM_FIRST_BYTE_TIMEOUT_MS` when the first attempt keeps timing out and the retry then succeeds, so the first attempt waits long enough too.